**`src/server-http.ts` defaults in the Managed Agents TypeScript MCP server**

`src/server-http.ts` is the HTTP entrypoint of the Claude Managed Agents TypeScript MCP server quickstart in anthropics/claude-quickstarts. It authenticates requests with a bearer token and checks the Host and Origin of each one. By default it binds to the loopback address `127.0.0.1`. Setting `HOST` to something else is not enough to change that: the server refuses to start on another host until `ALLOWED_HOSTS`, the public hostname clients will use, has been set.